Hannah, an operations analyst at a hospitality group, wants staff token usage from September 1, 2026 onward. She has typed `2026-09-01` into her notes and is unsure how to attach the date to a curl command.

Her organization is on a Claude Enterprise plan and already uses the Claude API's legacy Get Per-User Token Usage endpoint. It is a GET endpoint, so curl takes `-G` together with `-d` to pass `starting_at` as a query parameter:

```bash
curl -G https://api.anthropic.com/v1/organizations/analytics/user_usage_report \
    -H "Authorization: Bearer $ANTHROPIC_API_KEY" \
    -d 'starting_at=2026-09-01T00:00:00Z'
```

The value must be a timezone-aware RFC 3339 timestamp, and the start is inclusive. It can be no earlier than `2026-01-01T00:00:00Z` and, on the first page, must fall on a UTC day no more than 456 days before the current UTC day. The key needs the `read:analytics` scope. New integrations should use `GET /v1/organizations/analytics/usage`.